An office moves to a new IP address while its organization's Claude IP allowlist is on, and requests from there are blocked until someone adds that address. That fix can come from the organization's own network tooling, as can dropping unused ranges or pulling the current list for an audit. The tool for all three jobs is the Admin API's beta IP allowlist endpoint, `/v1/organizations/ip_allowlist`, which supports reading the list and replacing it.